A fiction-writing assistant built on Claude Fable 5.2 occasionally leaves an author without the scene they asked for, yet the error dashboard shows nothing. The developer's shell script treats any successful HTTP status as a finished answer. On `claude-fable-5-2`, safety classifiers may decline a request, and the Claude Messages API reports that decline as HTTP 200 with `stop_reason: "refusal"`. Because no error status is raised, status-code checks miss it. The script has to read `stop_reason` from the JSON body. With the body saved in `$response`, `jq` does the job:

```bash
stop_reason=$(echo "$response" | jq -r '.stop_reason')
if [ "$stop_reason" = "refusal" ]; then
  echo "request was declined"
fi
```

To have another model try after a decline, the developer can opt in to the beta `fallbacks` parameter, which re-runs the request on a fallback model.